Each month Ingrid, an operations analyst at a manufacturing firm, sends leadership a report on AI coding spend. She worries that her figures may miss some developers' activity, which would make the whole report hard to trust.

The on-demand webinar "How to control costs and show ROI for Claude Code on Google Cloud" includes this concern among the things it teaches. It covers keeping cost and access data accurate at the infrastructure level. The stated purpose is that "the numbers you're reporting reflect what's happening across every developer's session." Two kinds of data are named, cost data and access data, and the scope is every developer's session. For Ingrid, this is the part of the webinar that deals with whether her monthly Claude Code numbers match what developers really did.